Rashid owns a bicycle repair shop that rings up sales on Square. He worries about his online reviews and wonders whether search engines and AI tools find his website. Anthropic's Small Business plugin covers both concerns.

For reviews, `review-reputation` opens its connected path with any one of three kinds of connector: a CRM, a payments connector (PayPal, Square or Stripe), or a storefront (Shopify or Square). Rashid's Square account is enough. Gmail or Microsoft 365 and Zoho Desk are optional. With nothing connected, he can paste or export the reviews, and the skill works from those plus the web.

For visibility, `seo-ai-visibility` requires no connector at all, because it is web-native and crawls any public site. Shopify and Wix are optional connectors for it.